An IT administrator at a physician practice is asked to set up contract analysis on a colleague's laptop. She wants to know whether she must compile anything first and where to read the code that will run.

Nothing needs compiling. The server behind the Contract Reasoning skill lives in the `servers/documents/` directory of Anthropic's experimental Claude for Healthcare plugin. Its source is plain runnable `.mjs` files that use `node:sqlite`, with no build step, and `.mcp.json` runs `src/index.mjs` directly.

The laptop needs Node.js ≥ 22.13 on its PATH, which the server checks at startup. The server runs with no install at all. Only scanned PDFs and DOCX/XLSX/PPTX files require the liteparse extractor:

```
cd <plugin>/servers/documents && npm install
```